# How to upgrade to 0.3.142 of the Claude Agent SDK for TypeScript

Version 0.3.142 of the Claude Agent SDK for TypeScript carried three breaking changes and one change to exit codes. Work through them in order.

**1. Replace the v2 session API.** The release removed `unstable_v2_createSession`, `unstable_v2_resumeSession`, `unstable_v2_prompt`, `SDKSession` and `SDKSessionOptions`, after a deprecation period that began with 0.2.133. Move those calls to `query()`. A multi-turn conversation passes an `AsyncIterable<SDKUserMessage>`, and continuing an earlier session uses `options.resume`.

**2. Expect MCP servers that are not ready yet.** MCP (Model Context Protocol) servers began connecting in the background by default. The session starts immediately, and a slow server shows `status: "pending"` in `init` until it is ready. If one server is required in turn 1, mark it `alwaysLoad: true`. To get the old behavior back, a wait of up to 5 seconds before the first query, set `MCP_CONNECTION_NONBLOCKING=0`.

**3. Rewrite anything that reads `TodoWrite`.** Headless and SDK sessions switched to four Task tools: `TaskCreate`, `TaskUpdate`, `TaskGet` and `TaskList`. `TodoWrite` had been deprecated since 0.2.136. Code that consumed it by replacing a snapshot list should now accumulate state by task ID.

**4. Recheck exit-code handling for remote sessions.** A headless session started with `--sdk-url` used to exit 0 silently when its remote transport closed permanently. The release made it exit non-zero and write a diagnostic to stderr. The cases covered are a 401, 403 or 404, or a permanent WebSocket close. A script that launches such sessions can therefore tell this failure from a success by the exit code.